Five pieces of React state drive the chat component that the Zoom plugin in anthropics/knowledge-work-plugins shows for the Zoom Video SDK for Web:

```typescript
const [messages, setMessages] = useState<ChatMessage[]>([]);
const [inputValue, setInputValue] = useState('');
const [privilege, setPrivilege] = useState<ChatPrivilege>(ChatPrivilege.All);
const [receivers, setReceivers] = useState<any[]>([]);
const [selectedReceiver, setSelectedReceiver] = useState<number | null>(null);
```

Privilege begins as `ChatPrivilege.All`, and no receiver is selected at first. Each entry in `messages` has a string `id`, a string `message`, a `sender` of shape `{ userId: number; name: string }`, a numeric `timestamp` and a boolean `isPrivate`; the example names that shape `ChatMessage`.